Notes are piling up for a newly hired sales development rep before his first exploratory conversation with a prospect. He has observations about the account and a list of things his product does, but no order in which to say them.

The Common Room plugin's call-prep skill gives him a pattern. Its call-types guide structures the talking points for a Discovery call, the call meant to understand a prospect's pain, context and fit, as:

"Signal -> question -> how you might help"

Each talking point starts from a signal, such as one of those that triggered the meeting. It then moves to a question, and the guide asks for open-ended questions tied to those signals. Only in the third step does the rep raise how he might help. The Common Room plugin is partner-built and sits in Anthropic's knowledge-work-plugins GitHub repository.